**Q: My `Notification` hook in the Claude Agent SDK returns a deny decision so the agent changes course when certain notifications arrive. Is that the right approach?**

No. `Notification` hooks don't modify agent behavior. They receive system notifications from the agent so you can forward them to an external service such as Slack, and the callback should finish by returning an empty object. That holds in both Python and TypeScript. Here is the Python shape:

```python
async def notification_handler(input_data, tool_use_id, context):
    print(input_data.get("message", ""))
    return {}
```

In TypeScript, end the callback with `return {};`. If your goal is to block an operation, use a `PreToolUse` hook, which runs before a tool call and can return `permissionDecision: "deny"` inside `hookSpecificOutput`.